An orchard's irrigation planner runs as a Claude agent, and its developer has begun sketching a homemade loop: ask whether a job is waiting, grab it, execute the agent's tool calls on the farm's server, repeat.

Claude Managed Agents (beta, header `managed-agents-2026-04-01`) ships that loop already. A `self_hosted` environment has a queue of work items, each representing a session, and the `ant` CLI command `ant beta:worker poll` claims them. With `ANTHROPIC_ENVIRONMENT_ID` and `ANTHROPIC_ENVIRONMENT_KEY` set on the server, the default mode runs every session in process:

```bash
ant beta:worker poll
```

Should the developer later want her own code to decide how a job is handled, she adds `--on-work` with a script:

```bash
ant beta:worker poll --on-work ./start-job.sh
```

In that mode the poller still does the claiming, but it no longer runs tools itself. It calls the script once for each claimed work item.